The `ANTHROPIC_BASE_URL` variable tells a worker where its self-hosted Claude Managed Agents server is. When the worker runs in a per-session production container, choose the value from the container's point of view: it has to be an address that the container itself can connect to. Copying the quickstart stack's value, `http://127.0.0.1:8400`, into the container is a mistake, because a session's container cannot reach the server at that address.